**Worked example: planning a shared document processing agent**

Suppose a team at a financial institution is planning AI agents and applies the guidance in Anthropic's article "Building AI agents for financial services" (October 30, 2025).

*Choosing an entry point.* The article recommends targets with high impact and low risk, meaning processes where human oversight is already in place or where the consequences of imperfect automation stay minimal. Of the three entry points it names (customer service triage, internal knowledge retrieval, and routine data validation), the team picks data validation and keeps people in the verification loop.

*Deciding how to scale.* After initial success, the team could build a separate tool for each department. The article says organizations get better results from foundational capabilities that several departments share, so the team builds one document processing capability. In the article's example, the system that automates bank reconciliations and invoice processing can also help compliance teams analyze regulatory documents and give other departments financial data extraction. Each department contributes use cases that strengthen the core and benefits from improvements that other teams drive.

*Checking the architecture.* The team reviews its design against the regulatory considerations the article lists: SOC 2 and PCI DSS compliance for AI data processing workflows, evidence-based validation of risk assessment accuracy, and documentation requirements for AI decision audit trails.

*Accounting for multiple regulators.* A single transaction, the article notes, might trigger requirements from the SEC, the FDIC, state banking authorities, and international bodies in the case of cross-border payments. It says agents must understand which frameworks apply to each decision and how to document actions for different audit requirements, in addition to knowing what actions to take.